**How do I page through plugin usage results in the Claude API?**

*I'm pulling plugin stats for my org and only want to know what comes back and when to stop looping.*

The Get Plugin Usage endpoint, `GET /v1/organizations/analytics/plugins` (part of the Claude API's beta organization analytics), returns two top-level fields. `data` is an array of `BetaAnalyticsPluginActivity` rows. `next_page` is an opaque cursor string for the following page, and it becomes null once no results remain, which is your signal to stop. To continue, send that cursor back in the `page` query parameter without trying to parse it. On the request side, the endpoint accepts an `anthropic-version` header, which is optional. Your API key needs the `read:analytics` scope.